**Sanity connector: rules and guidance tools**

The Sanity connector for Claude carries four tools for rules and guidance in addition to those that work on content, schemas and projects. Its Claude marketplace listing names them:

```
get_sanity_rules
list_sanity_rules
migration_guide
read_docs
```

Two of the names refer to Sanity rules, one for getting them and one for listing them, while the other two refer to a migration guide and to reading documentation.